**Three new keys, same refusal**

A developer at a film post-production house wants an overview of Claude sessions run on editors' workstations. Each request fails, whichever session is named. Suspecting permissions, the developer creates new keys with other scopes and searches the settings, with no effect.

The reply from the Compliance API is this 404:

```text
Local sessions are not available.
```

The local session endpoints, the list endpoint among them, send it while the endpoints themselves are unavailable to the parent organization. The session ID plays no part. No key, scope, or setting on the customer's side changes the response, which explains why the new keys did nothing.

The condition can be temporary. The developer should try again on the next scheduled run and, if it persists, contact the Anthropic representative with the `request-id` response header.